The maintainer of an open-source documentation generator has users on every major cloud. She wants one default model for which Claude can be given a token allowance per job, without keeping a separate default for each provider.

Task budgets supply the allowance as an advisory token count for a full agentic loop. They are in beta on the Messages API, and model support varies by platform. Six models support task budgets everywhere the feature is offered:

- Claude Opus 5.5, Claude Opus 5 and Claude Opus 4.8
- Claude Sonnet 5.6 and Claude Sonnet 5.5
- Claude Haiku 5.5

Each one is listed on the Claude API, Claude Platform on AWS, Claude Models on Google Cloud (Anthropic managed and Google managed) and Microsoft Foundry (hosted on Anthropic and hosted on Azure). She chooses her default from these six, sets `output_config.task_budget`, and includes the beta header `task-budgets-2026-03-13`.